**Claude can only write scripts, and running them is on me. Right?**

*I want sales figures analyzed and a summary file produced, and I've been copying Claude's code into my own terminal.*

You can skip the copying. Claude Platform offers a code execution tool that runs Python and Bash code in a sandboxed container, an isolated environment for executing that code. With it, Claude can analyze data, generate files, and iterate on a solution. For your sales task, that means Claude can run the analysis, revise its code, and produce the summary file.

One version rule applies when you combine tools in a Claude API request. If you include a code execution tool alongside the `_20260209` or later versions of web search or web fetch, use `code_execution_20260120` or later, because the API rejects older code execution versions in that combination.